To recognize a Claude Managed Agents session in logs and dashboards, give it a human-readable name such as "Hello World Session" when creating it; the optional string for this is `title`. A developer may also want to store their own key-value pairs on the session. Those go in `metadata`, an optional object on the same create request. Neither field is required for the session to be created.